**Q: I thought every Claude tool needed a hand-written JSON `input_schema`. A teammate says Python can skip that. Is that right?**

Your teammate is right for the Anthropic Python SDK's beta tool runner. The `@beta_tool` decorator builds the tool's schema from the function's signature and docstring. Import it with `from anthropic import beta_tool`. The zoom function in the Claude Cookbook zoom-tool notebook has typed parameters and describes each one under `Args:` in the docstring. Shortened, it looks like this:

```python
from anthropic import beta_tool

@beta_tool
def zoom(x1: int, y1: int, x2: int, y2: int, image_index: int = 0) -> list:
    """Zoom into a rectangular region of an image to see it magnified.

    Args:
        x1: Left edge of the region in pixels (origin is the image's top-left corner).
        y1: Top edge of the region in pixels.
        ...
    """
```

The decorated function then goes into `client.beta.messages.tool_runner` as `tools=[zoom]`.